Marta teaches a programming class on a projector and wants nothing in her terminal to be clickable, because stray clicks keep opening her browser mid-lesson. A colleague's old notes warn that setting the link option to "off" made things worse.

The option is Claude Code's `FORCE_HYPERLINK` environment variable. Setting it to `0`, `false`, `no`, or `off` renders all hyperlinks as plain text. That includes the footer PR or merge request badge and long sign-in URLs, which are links even when the variable is unset.

Her colleague's warning fits an older release: before Claude Code v2.1.314, `false`, `no`, and `off` enabled hyperlinks instead. `0` is not among the values that behaved that way, so Marta chooses it for her Windows PowerShell session:

```powershell
$env:FORCE_HYPERLINK = "0"
claude
```